Seat limits apply to the Red Team Access and Specialized Access tiers of Anthropic's Cyber Verification Program (CVP) in Claude Console. For these two tiers, the Console shows how many seats the organization is using, and every organization admin counts as a seat. Going over the tier's limit affects the whole organization: every workspace loses CVP access until the count is back within the limit.